**Questions and answers: how Claude for Manufacturing treats plant data**

Claude for Manufacturing is an Anthropic plugin of twelve skills for factory work, kept in the `claude-plugins-official` GitHub repository as a reference implementation provided AS IS. The answers below give the commitments made in its README.

*How much do the skills read, and what can they write?*
The principle is "Your data stays yours." A skill reads what it needs for the run at hand. It writes only what the user has approved.

*Will finished outputs be saved into Microsoft 365 automatically?*
Not by default. Microsoft 365, the connector that the plugin uses for documents, mail and the export folder, is read-only by default. Outputs therefore return to the user as files and pages, and placing them is the user's job.

*Does every output come back that way?*
All but the plugin's two dashboards. Those are kept privately in the user's own Claude artifact store.

*What appears when a number is illegible?*
The skill reports it as unreadable. Guessing is ruled out under the heading "No invented numbers."

*Does an empty result show up as zero?*
Never, according to the README. Empty is reported as empty.

*How would a user learn that the data is old?*
From the top of the output. Scheduled file exports are the plugin's designed path for plant data, and the README's example is an export that stopped running three weeks ago. The user is told so at the top and not in a footnote, a rule summarized as "Freshness is a headline."